**Three nested attributes with no listed fields**

Three read-only nested attributes make up the tool execution policy that the Anthropic Terraform provider reports for an agent's `grep`, `read` and `glob` tools, and the documented schema shows no fields inside any of them. Their names are `auto`, `always_ask` and `always_allow`. In the `anthropic_beta_agents` data source they appear within each of those tool configs of `agent_toolset_20260401`, inside the block named `permission_policy`. The paths for `grep` follow, and `read` and `glob` use the same pattern.

```text
items.tools.agent_toolset_20260401.configs.grep.permission_policy.always_allow
items.tools.agent_toolset_20260401.configs.grep.permission_policy.always_ask
items.tools.agent_toolset_20260401.configs.grep.permission_policy.auto
```